Between patients, a dental hygienist named Aiko has little time to log a glass of water, and swiping through Home Screen pages to find her tracker takes too long. The tracker is a custom widget made in a chat with Claude for iOS (in beta on the Pro, Max, and Ultra plans).

A Control Center control suits her, because a control runs the widget's main action, which here is logging the glass. To add one, she opens Control Center, taps "+," and taps "Add a Control." Under Claude she chooses "Widget action," then chooses her water tracker.

The same control can serve as a Lock Screen button or work with the Action button. Not every custom Claude widget has a control. If hers doesn't, Aiko asks Claude to add one.